In civil mode, the `/claim-chart` skill from Anthropic's claude-for-legal repository maps the elements of a cause of action or defense against evidence, and it has Claude load a set of materials first. These are the complaint or counterclaim, for the counts actually pleaded; any answer, for the affirmative defenses actually pleaded; the relevant pattern jury instruction source; and the governing statute if the claim is statutory. Claude is also told to load the evidence corpus: deposition transcripts, declarations, produced documents and expert reports.